Before launching her MCP client for language tutors, Yuki starts a list of every server her users might want, planning to contact each operator. The list is out of date within a week.

With Client ID Metadata Documents she can drop it. The Model Context Protocol proposal SEP-991, created 2025-07-07, describes them as requiring no client pre-coordination. A client doesn't need to know about servers in advance. It only has to host its metadata document, a JSON file at an HTTPS URL that also serves as its client ID. Trust flows from the client's domain, not from prior registration.

Yuki's task is therefore to publish one document, at an address like `https://app.example.com/oauth/metadata.json`. Servers still control access, and a protected server can restrict itself to trusted domains or specific clients. SEP-991 is a historical record, so she should build against the current MCP specification.